**Glossary: terms for converting Claude's image coordinates after the response**

These entries cover the vocabulary of mapping pixel coordinates from the Claude API back onto your own image or screen.

**Automatic resizing.** The default treatment of an image that is larger than the called model's limits: Claude shrinks it and processes the smaller version. It has three boundaries. An image block that sets `"transformations": { "oversized_image": "error" }` is rejected instead of shrunk. An image beyond the API's request limits fails with a validation error. Screenshots and zoom images returned in a `tool_result` to the computer use and browser use toolsets are rejected whenever they exceed the model's limits.

**Resized dimensions.** The width and height of the image Claude actually processed, before padding. Returned coordinates are pixel positions in this image.

**Resolution tier.** The group of limits that decides the resized dimensions. The standard tier has an edge limit of 1568 and a token limit of 1568; the high-resolution tier has 2576 and 4784. Conversion code that assumes the wrong tier computes the wrong resized dimensions and shifts every coordinate without raising an error.

**Padding.** Extra area that Claude adds along the bottom and right edges only. The origin `(0, 0)` stays in the top-left corner, so one linear factor for x and one for y undo the resize.

**Relative coordinates.** A position expressed as fractions in [0, 1] of the resized width and height. Multiplying the fractions by a target's width and height finds the same spot on the original image, a full-resolution scan or a screen.

**Display scale factor.** The ratio between screenshot pixels and logical coordinates on a HiDPI display. When the two differ, divide by this factor as well before acting on the screen.